**Q: My `TaskCompleted` hook ran even though nobody called `TaskUpdate`. I thought an explicit update was the only trigger?**

An explicit update is one of two triggers for the Claude Code `TaskCompleted` hook event. The first is the one you expected: any agent explicitly marks a task as completed through the `TaskUpdate` tool. The second happens with agent teams: a teammate finishes its turn while it still has in-progress tasks. That second case explains a run with no `TaskUpdate` call behind it.

Because `TaskCompleted` doesn't support matchers, your handler fires on every occurrence of both situations. The input may include `teammate_name`, the name of the teammate completing the task, though that field can be absent.